**Three forms of null baseline**

A null baseline is a known-bad input for testing the harness of a Claude API eval. It can be empty output, one constant answer for every case, or the majority class. Sent through the complete pipeline, it is supposed to fail; if it doesn't, the grader is too lenient. Its partner is the oracle, a known-good input such as the reference answers. The pair costs minutes to run and surfaces most wiring bugs before a full pass is spent discovering them.